**`budget` on a Claude Managed Agents session**

`budget` is an optional CreateSession field in Claude Managed Agents (beta, header `managed-agents-2026-04-01`). It sets a hard dollar cap on the session's list-priced spend. The `amount` is an integer string in minor units, meaning cents: `"2500"` is $25.00 and `"500"` is $5. `USD` is the only currency.

```json
{
  "agent": "agent_abc123",
  "environment_id": "env_abc123",
  "budget": {
    "type": "limit",
    "max_list_cost": { "amount": "2500", "currency": "USD" }
  }
}
```